**`body_mismatch` on a fallback credit retry. I only dropped a beta header the fallback model doesn't need. Headers count?**

They count. With fallback credit (beta), the retry has to send the same betas as the refused Claude request, and a change of model is no reason to add or drop one. The reason `body_mismatch` covers a differing beta as well as a differing field or message. To redeem within the token's 5 minutes, restore what differs, or leave out the assistant message that you added.

The `server-side-fallback` and `fallback-credit` betas are exempt from matching, so the two requests can use different ones, but the retry must still send one of them. Two more, `fast-mode-2026-02-01` and `thinking-binding-controls-2026-08-01`, are exempt only on some platforms.